**How to install and remove the Claude Security plugin**

The Claude Security plugin scans a codebase for vulnerabilities from within Claude Code. These steps set it up from a terminal.

1. **Confirm your access.** The scan orchestrates its agents with dynamic workflows, which need a paid plan, Anthropic API access, or a third-party provider such as Amazon Bedrock, Google Cloud's Agent Platform, or Microsoft Foundry. Pro subscribers must turn them on by opening `/config` and using the Dynamic workflows row.

2. **Check your machine.** Linux, macOS, and Windows are supported. Python 3.9 or later has to be on your `PATH` under the name `python3`:

   ```bash
   python3 --version
   ```

   The plugin's tooling relies on the Python standard library alone.

3. **Install from the official Anthropic marketplace.** Run `claude`, then paste this at the Claude Code prompt:

   ```text
   /plugin install claude-security@claude-plugins-official
   ```

4. **Pick a scope.** A panel opens. Select **Install for you (user scope)** to make the plugin available in all your projects.

5. **Wait for the confirmation.** The message `Plugin is now active.` means that you can start scanning.

The terminal is not the only route. The plugin can also be installed in the VS Code extension or in the desktop app.

**Removing it**

Open the `/plugin` menu in Claude Code and uninstall the plugin there, or run this in your terminal:

```bash
claude plugin uninstall claude-security
```